Every evening a stargazing app pushes a note about what is visible overhead, written by Claude Opus 5.6. The founder wants a particular shape (object, direction, best time, one line of wonder) and has tried to describe it with a growing list of adjectives such as "warm but brief".

Showing finished notes is the more dependable route. Few-shot prompting, also called multishot prompting, means adding examples of the desired output to the prompt. On the Claude API it is one of the most reliable ways to steer the format, tone and structure that current Claude models produce, and it improves accuracy and consistency. Three to five well-crafted examples give the best results:

```xml
<examples>
  <example>Jupiter, low in the east, best after 10 pm. Its moons show in binoculars.</example>
  <example>Orion, due south, best at 9 pm. Three stars mark the belt.</example>
  <example>Crescent Moon, west, best at dusk. The dark side glows faintly.</example>
</examples>
```